**What can change between two pages of a session listing?**

Page size can change midway through a listing of Claude Managed Agents (beta) sessions, and so can most filters. Sort direction can't: flip `order` from `desc` to `asc` on `GET /v1/sessions` while sending an old cursor and the API answers with a 400. The same status comes back if a `created_at` filter is altered so that it no longer includes the position the cursor points to. The direction is locked because the opaque `page` cursor encodes the `order` of the request that generated it.